# Worked example: colouring a floor whose thresholds are not yet set

Suppose a plant uses the `daily-production-report` skill from the Claude for Manufacturing plugin, and its plant profile holds only a placeholder on the `OEE thresholds` line. That line normally reads "good at or above X%, poor below Y%", where OEE is overall equipment effectiveness. The figures below are illustrative.

With the line missing or a placeholder, the floor schematic falls back on the skill's defaults: Good at or above 75%, Watch from 60% up to the good line, Poor below 60%. All three are configurable. The legend prints the active cutoffs, as it always does, and adds this note once:

> Colours use default thresholds (75% / 60%), not confirmed for this plant.

| Machine | Figures | Result on the schematic |
|---|---|---|
| A | OEE 75% | Good, since the line is "at or above" |
| B | OEE 60% | Watch |
| C | OEE 59% | Poor |
| D | OEE 82%, outage open since 02:20 | Poor, printed "down since 02:20" |
| E | OEE 70%, availability 104% | Watch fill, availability printed as 104% |
| F | OEE 78%, resting on an unapproved normalization | Good, marked "provisional" as in the tables |

Machine D shows that thresholds colour OEE only: a currently down machine is always poor, and its ongoing outage has a null duration, so "down 0 min" is never drawn. No-data machines and unconfirmed mappings are likewise never recoloured by a threshold. Machine E shows that availability above 100% is not clamped, while the fill follows OEE.

If the plant wants different cutoffs, a report run cannot make the change. It takes the profile's two-turn approval through the `onboarding` skill, and the default note disappears only when the plant has confirmed values.